**Q: Someone on my team thinks Foundry trails Google Cloud on which Claude models can call tools from code. Is one ahead?**

Neither is. Claude Models on Google Cloud (Anthropic managed) and Microsoft Foundry (hosted on Anthropic) share a single list of 18 models for programmatic tool calling in the Messages API. It matches the Claude API's 19-model list with one omission, Claude Mythos Preview. Claude Mythos 5.2, Mythos 5.1, and Mythos 5 are on it, along with Fable 5.2, 5.1, and 5; Opus 5.6, 5.5, 5, 4.8, 4.7, 4.6, and 4.5; Sonnet 5.6, 5.5, 5, and 4.6; and Haiku 5.5. The feature requires the code execution tool at `code_execution_20260120` or later.